**When to use a one-off Claude Tag recap**

A one-off recap in Claude Tag is a summary of Slack conversation that @Claude returns a single time, in response to one message. It suits moments when you have fallen behind on something specific. A thread that ran to forty replies overnight is one such case. A channel you skipped for a week is another. In either situation, you ask for the catch-up you need in a channel Claude is in.